`jwks_uri` doesn't move to the tunnel when you publish split metadata, the method that edits OAuth documents for an MCP tunnel in Claude Enterprise. It stays on a hostname that the MCP server can reach, and so does any introspection endpoint, because the MCP server is their caller. Revocation and userinfo endpoints get the opposite treatment. If the authorization server's document lists either one, put it on the tunnel hostname of the authorization server's route, since Claude calls it.